Context window accounting on the Claude API covers both directions of a request. On the input side, it includes the system prompt, the tool definitions and every entry in `messages`, whether that entry holds text, a tool result, an image or a document. On the output side, it includes whatever Claude generates for that turn, and extended thinking is part of that output. The context window, meaning all the text the model can reference while responding, has to hold both sides together.